To check whether an existing cluster can host self-hosted Claude Managed Agents, ask four questions. Is Kubernetes at 1.30 or newer? Is the Agent Sandbox controller present? Do some nodes run gVisor? Does the network plugin actually enforce NetworkPolicy? On Google Kubernetes Engine (GKE), the last three are answered by enabling the Agent Sandbox add-on, adding a GKE Sandbox node pool, and using either Dataplane V2 or Calico.